**Why skipping edit prompts carries extra risk inside a JetBrains IDE**

Tired of approving each change during a long refactor in IntelliJ IDEA, a developer wants Claude Code to stop asking about file edits. He reasons that shell commands will still need his approval, so nothing can run without him.

The `acceptEdits` permission mode does what he wants for edits: it approves most of them inside the working directory without asking, except in protected paths. His reasoning has a gap, though. In a JetBrains IDE, Claude Code in `acceptEdits` mode may be able to modify IDE configuration files that the IDE can execute automatically. This may increase the risk of the mode and allow bypassing Claude Code's permission prompts for Bash execution.

If he is relying on those Bash prompts, he should consider Manual mode for edits.